**Amazon Bedrock and web search in Claude Desktop on 3P**

Amazon Bedrock does not offer Web Search natively when it is the inference provider for Claude Desktop on third-party (3P). A Bedrock deployment should use the built-in web search, which is the bundled `websearch` server that an administrator adds to the `managedMcpServers` configuration key. That server runs each search in the desktop app itself, not at the provider. For that reason it works on every inference provider, Amazon Bedrock included.